A company that wants to reach teams using Claude has a choice of routes: publishing a plugin, listing an agent or product, or joining the partner network. All of these lead into the Claude Marketplace at claude.com/marketplace. The three routes mirror what teams do there, which is add plugins, buy agents and products, and scale with service partners.